An education technology firm has a parent company and a sister subsidiary, and its engineers want to submit work to Anthropic's k12-teacher-skills repository. The firm's legal assistant has to determine who is actually making the deal and whether the three related businesses are treated separately.

Section 1 of the k12-teacher-skills Individual Contributor License Agreement (CLA), version 2.2, supplies the definition. "You" (or "Your") means the copyright owner, or a legal entity authorized by the copyright owner, that is making the agreement with Anthropic. For legal entities, the CLA groups related organizations together. The entity making a Contribution and all other entities that control it, are controlled by it, or are under common control with it are considered a single Contributor. If the parent controls both the firm and its sister subsidiary, all three count as one Contributor.